A mobile app for planning marathon training cancels a stream after several quiet seconds. Its watchdog timer restarts only when answer text arrives. With Claude Opus 5.6, complicated plans get canceled before a single word appears.

The stream is not silent during that gap. While Claude Opus 5.6 thinks, the API sends an empty `thinking_delta` event about once a second. The app ignores these events because they contain nothing to display, so its timer runs out on a healthy connection. The wait is especially visible with `display: "summarized"`, since Claude Opus 5.6 returns each thinking summary only after the reasoning ends. The repair is small: move the timer reset out of the text handler so that any event from the stream, including an empty `thinking_delta`, resets the idle timeout.